**How do I find out if a restriction is lowering our connector numbers?**

*A teammate mentioned that "restricted" organizations get low connector stats from the Claude Enterprise Analytics API. Which stats, and how would I know whether that's us?*

Three numbers are involved: `distinct_connectors_used_count` in user activity, plus `distinct_user_count` and `unclassified_call_count` for each connector in connector usage. They can be low on any date, including after December 14, 2026, for an organization that uses customer-managed encryption keys. The same is true under some other data-handling restrictions, so having no customer-managed keys doesn't settle the question. To check whether such a restriction applies to your organization, ask your Anthropic account team.